**My Claude API calls succeed. Does that mean the user profile ID got through?**

*No errors since deploy, and our logs show the ID on outgoing calls, so I'm about to close the ticket.*

Success proves nothing about delivery, since the response doesn't echo the ID back. The end customer's `uprof_` ID can go missing in two ways: a code path you overlooked never sets it, or a proxy or gateway strips the `anthropic-user-profile-id` header. Logging the ID with each request is useful for counting end-customer requests that left without one. Those logs record what you sent, however, and can't tell you what reached Anthropic.